Sequential agent workflows, which follow predetermined control flow, have operational predictability as their key advantage, according to Anthropic's "Building Effective AI Agents" guide. A team can map out the entire process flow, estimate execution costs and debug issues by examining specific workflow stages. The guide notes that this comes at a price: less flexibility when handling edge cases or novel scenarios that don't fit the predefined workflow structure.